An on-call engineer needs a brief answer now, while later answers in the same conversation should carry no such limit. In Python, build the `messages` list with the word limit as a system entry directly behind the user's request, and mark it to clear at the next user message. Send it with `client.beta.messages.create`, since this Claude Messages API feature, the turn-scoped system message, is in beta.

```python
client = anthropic.Anthropic()

messages = [
    {"role": "user", "content": "Summarize where the database migration stands."},
    {
        "role": "system",
        "clear_at": "next_user_message",
        "content": "The reader is on call: keep this reply under 50 words.",
    },
]

response = client.beta.messages.create(
    model="claude-opus-5-6",
    max_tokens=4096,
    messages=messages,
    betas=["mid-conversation-system-clear-at-2026-08-21"],
)
```